**`This session restarted <time> after its next /loop wakeup was due, so that wakeup will not fire`**

This Claude Code message concerns a background session that had a `/loop` wakeup coming up. The session restarted only after the moment when that wakeup was due, and `<time>` shows how much later the restart happened. As a result, that particular wakeup will not fire. The message is one of Claude Code's background session errors.